# How to Name Your Own MCP Extension

These steps follow SEP-2133, the Model Context Protocol (MCP) proposal on extensions created on 2025-01-21. It is a finalized historical record, so confirm the rules against the current MCP specification. An extension is an optional addition to the specification, and each one needs a unique extension identifier.

**1. Use the two-part format.**

```
{vendor-prefix}/{extension-name}
```

The naming rules match those for MCP `_meta` keys, with one difference: an extension identifier must include the prefix.

**2. Build the prefix from a domain you own or control.** The prefix SHOULD be that domain name reversed, much like a Java package name. The convention exists to prevent identifiers from colliding. A company holding `example.com` uses `com.example/`.

**3. Add the extension name.** A WebSocket transport from that company becomes:

```
com.example/websocket-transport
```

**4. Plan for breaking changes.** A change is breaking when it would cause existing compliant implementations to fail or behave incorrectly. Removing or renaming a field counts, as does changing a field's type, altering the semantics of existing behavior, or adding a new required field. Any such change MUST ship under a new identifier, as in this pair:

```
io.modelcontextprotocol/oauth-client-credentials
io.modelcontextprotocol/oauth-client-credentials-v2
```

**5. Know the standing of your extension.** Developers outside the MCP organization may introduce and govern extensions themselves. These are unofficial extensions, which MCP governance does not recognize. SEP-2133 said that externally maintained extensions would likely come at a later stage.